The PR Review Toolkit, Anthropic's plugin of six pull request review agents, is installed from the user's personal marketplace, according to its README. The steps are to run `/plugins`, find the entry named "pr-review-toolkit", and install it:

```bash
/plugins
# Find "pr-review-toolkit"
# Install
```

The README adds that the plugin can be added manually to settings if needed.